**In-flight conversations on the day of a model cutover**

Conversations still open on Claude Fable 5.1 or Claude Opus 5.5 don't have to be abandoned when traffic moves to a newer model. Those whose `system`, `tools` or earlier messages were altered along the way can hit a 400 error from the prefix check, the per-request test for mid-conversation edits. Reasoning from `claude-fable-5-1` stays with the conversation after the move, because its thinking blocks are readable by the model that takes over, Claude Fable 5.2 (`claude-fable-5-2`).